**Deciding when to refresh a cached Claude Tag channel**

A cache of Slack channel settings from the Claude Tag API (beta, Claude Enterprise only) needs a cue to refresh. A newer last-changed time is such a cue, since setting changes made in Slack, in claude.ai or through the API all move it. The fresh read may match the cached copy, because changes that no response shows can move the time too. It can also miss an edit: a person's reply mode change on a channel shared across Enterprise Grid workspaces might not move it. The field is `updated_at`.